**Q: In a Cowork cloud session, are plugin env writes unrestricted if sec-default isn't seated?**

No. In a Claude Code session that asks its organization for its settings (a Cowork cloud session), the restriction holds with or without the sec-default mod. Any plugin, built in or not, may set or unset only a variable that the filters on settings `env` would let a person's own settings file set there. Other writes, the proxy and certificate variables among them, are answered `{ deny }`. A plugin enabled by the container's managed settings is held too, since the session may be able to write that file. So is a write or unset of any name a higher settings tier sets: the project's, the local one, a `--settings` file's or the organization's `env`.